**Does injected system context reach my subagents' threads?**

*I run a Claude Managed Agents session where a lead agent delegates to several subagents. If I send a `system.message` with a new style rule, does every thread get a copy? And does each subagent's model get vetted for support?*

No on both counts. A `system.message` lands on the primary thread only. Because of that, the model support check examines just the agent's primary model and does not consider the models that subagents run on. A lead agent on Claude Opus 4.8 can receive the event even if a subagent uses Claude Sonnet 5, which does not support it. Reverse those roles and the event is rejected with a `model_does_not_support_mid_conversation_system` validation error, regardless of the subagent's supported model.